**How the Claude Science desktop app proved who its user was**

An IT technician at a university institute is writing short notes on each program that he removes from shared workstations. His template has a field for how the program identified itself to its vendor, and he is unsure what to enter for Anthropic's research app.

The entry is OAuth tokens. The Claude Science desktop app authenticated with Anthropic's servers using OAuth tokens, which are credentials that an application presents on behalf of a signed-in user. This form of authentication is intended exclusively for purchasers of Claude Pro, Max, Team and Enterprise subscription plans. The support article "Logging in to your Claude account" on support.claude.com has more on how users authenticate this way.

The app has closed, and Claude Science is now in Claude. Access ended on December 16, 2026, or January 8, 2027 for Enterprise.